# Code Review: A Shell Script That Archives a Memory Store on Claude Platform on AWS

The submitted script archives a memory store, a container for agent memories, through the Claude API's beta archive endpoint.

```bash
# Archive now; we can undo it later. Do not run twice!
curl https://aws-external-anthropic.$AWS_REGION.api.aws/v1/memory_stores/$MEMORY_STORE_ID/archive \
    -X POST \
    --aws-sigv4 "aws:amz:$AWS_REGION:aws-external-anthropic" \
    --user "$AWS_ACCESS_KEY_ID:$AWS_SECRET_ACCESS_KEY" \
    -H "x-amz-security-token: $AWS_SESSION_TOKEN"
```

**The first half of the comment is wrong.** Archiving a memory store can't be undone. Please rewrite it so that nobody runs the script expecting a way back.

**The second half is unnecessary.** A request against a store that is already archived returns the store unchanged, so a second run with the same ID does not alter it.

**Three headers are missing.** The endpoint lists `anthropic-version` (a string), `anthropic-beta` (an array of AnthropicBeta) and `anthropic-workspace-id` (a string), each marked optional. Anthropic's reference request for Claude Platform on AWS sends all three, and I suggest matching it. The beta value there is `agent-memory-2026-07-22`, paired with version `2026-10-21`, and the workspace header names the workspace.

**The signing is right.** The regional host, the SigV4 option, the access key pair and the session token header all agree with the reference request.

Suggested revision:

```bash
# Irreversible. Repeating it on an archived store returns the store unchanged.
curl https://aws-external-anthropic.$AWS_REGION.api.aws/v1/memory_stores/$MEMORY_STORE_ID/archive \
    -X POST \
    -H 'anthropic-version: 2026-10-21' \
    -H 'anthropic-beta: agent-memory-2026-07-22' \
    --aws-sigv4 "aws:amz:$AWS_REGION:aws-external-anthropic" \
    --user "$AWS_ACCESS_KEY_ID:$AWS_SECRET_ACCESS_KEY" \
    -H "x-amz-security-token: $AWS_SESSION_TOKEN" \
    -H "anthropic-workspace-id: $ANTHROPIC_AWS_WORKSPACE_ID"
```